Seven inquiries came in for a plumbing company since yesterday, and one is far more pressing than the rest. The owner skims his morning summary between calls and needs that one to reach him first.

The speed-to-lead skill in Anthropic's Small Business plugin sets the order of this summary, which it calls the digest. Claude is told to put hot leads first, always, with one instruction attached, and to place everything else after. Listing inquiries in the order they arrived is named as the bad approach.

The reason given in the skill's gotchas file is that the digest exists to get the owner to act. A hot lead listed fourth, chronologically, in a list of seven "is a hot lead that waits until lunch."